**Whether a span holds content, and how much of it**

Deciding what text goes into Anthropic SDK spans involves two separate choices. First, should prompts and responses be included? The default mode is `metadata_only`, and choosing `content` includes them. You make that choice through `traces.content_mode` or by setting `ANTHROPIC_OPEN_TELEMETRY_TRACES_CONTENT_MODE=content`. For streamed requests in Python, the response appears in the span only if you read the stream with `messages.stream()`. Second, what limit applies to each OpenTelemetry span's content? It starts at 0.75 MB and is changed through `traces.max_content_bytes`, whose environment variable is `ANTHROPIC_OPEN_TELEMETRY_TRACES_MAX_CONTENT_BYTES`.